**Q: What does "multiagent orchestration" actually mean in Claude Managed Agents? Is it several sessions talking to each other?**

It happens inside one session. Multiagent orchestration, a beta feature of Claude Managed Agents, lets one agent coordinate with other agents within a single session to finish complex work.

The agents can run in parallel, and each one has its own isolated context. That arrangement has two benefits. It helps improve the quality of the output, and it can also shorten the time to completion. Treat the second as a possibility and not a guarantee: parallel agents can finish a job sooner, but they are not promised to do so on every task.